IronFlock is a connector listed in the Claude marketplace. It links Claude to industrial machines, IoT (Internet of Things) devices, edge applications and operational data. The listing describes its purpose as bringing real-world manufacturing insights into AI workflows, and it presents the connector as a way of bringing the physical world into Claude.